A buyer at a valve manufacturer suspects that a bad batch of purchased castings caused a run of leaks. She wants the investigation to name the foundry, but the business system holding lot numbers and receiving records is out of reach this week.

For the `root-cause-capa` skill in Anthropic's Claude for Manufacturing plugin, that system is the ERP, either NetSuite or Infor M3, and it supplies lots and material receipts. When the ERP is unavailable, lot and material-receipt evidence is missing, so a supplier-caused determination usually cannot be reached. The skill tells Claude to say that rather than reach the determination on weaker grounds.

The caution reflects what the determination does. It says a vendor caused a defect and starts a search for an alternate source, and the skill regards it as a commercially significant claim that needs a human owner.